**Questions and Answers: Sending Campaigns with Constant Contact in Claude**

*Where is the Constant Contact app listed, and what does it claim to do?*
It appears in the Claude marketplace at claude.com/marketplace/plugins/constant-contact. The tagline is "Chat.Preview.Send." According to the listing, the app carries a user from an idea for an email to a polished, ready-to-send campaign.

*What does the "Send" part require?*
A Constant Contact account. Once the email is ready to go out, the user either connects an account or creates one. The user then imports the email and reaches their audience.

*Does someone need to be a Constant Contact customer already?*
The listing offers both paths at the sending stage: connecting a Constant Contact account or creating one.

*Which tools deal with email campaigns?*
Three tools in the app have "EmailCampaign" in their names: `createEmailCampaignUsingPOST`, `renameEmailCampaignUsingPATCH` and `updateEmailCampaignActivityUsingPUT`. Their names point to creating a campaign, renaming it and updating a campaign activity.

*Which tools deal with addresses?*
There are five. For physical addresses, the app includes `getPhysicalAddress`, `putPhysicalAddress` and `addPhysicalAddress`. For email addresses, it includes `retrieveEmailAddresses` and `addAccountEmailAddress`.

*Does the listing explain how each tool is called?*
It gives the tool names only, without parameters or examples.